Logging a failed federated token exchange is more useful with the HTTP status, the response body's error details and the request ID. An Anthropic SDK supplies the first two in any language. The request ID is missing in C# and PHP; other SDKs place it on the error, in the exception's response headers, or inside the message. The type that holds this information for Workload Identity Federation is `WorkloadIdentityError`, except that Ruby uses `Anthropic::Credentials::WorkloadIdentityError`, Go `error`, Java `UnexpectedStatusCodeException`, C# `WorkloadIdentityException` and PHP `OAuthException`.